**I'm new to Anthropic's Claude for Financial Advisors plugin. Our portfolio software only does lookups and reports, with no holdings feed. Am I going to be asked for permission every single time Claude searches for a client?**

No. For a portfolio system like that, one that returns no structured holdings, the plugin's rules in `partials/rules/report-only-systems.md` class lookups as reads that need no confirmation from the advisor. The reads include searching for a household or account, looking up its current value, owner or address, listing which reports are on offer, and reading a report's parameters. Claude is told to go ahead with all of those. The step that does get confirmed with you first is actually running a report.